**Q: I'm new to ChatGPT Ads and hopeless at writing ad text. Someone told me the OpenAI Ads Optimizer plugin for Claude can draft it from what I tell it about my product. Is that right?**

Yes, that matches how Automations.app describes one of the skills. In OpenAI Ads Optimizer by Automations.app, a plugin in the Claude marketplace, the `ad-copy-variant-studio` skill drafts clear headline and description variants for ChatGPT Ads. It bases them on product and landing page claims that the user provides, so you supply the claims about your product and your landing page, and the skill drafts the variants from those. The plugin is independent and is not affiliated with or endorsed by OpenAI.